**"Extended thinking" and "adaptive thinking" sound like the same thing to me. What's the actual difference when people talk about migrating?**

They are two ways of controlling how Claude reasons before it answers on the Claude API. Extended thinking uses a fixed budget: the request sets `thinking.type` to `"enabled"`, and `budget_tokens` determines the depth. Adaptive thinking has no budget. The request sets `thinking.type` to `"adaptive"`, and depth comes from an effort level in `output_config.effort`.

Migrating means trading the first pair of settings for the second. Claude Opus 4.6 and Claude Sonnet 4.6 accept both styles, with extended thinking deprecated there. Claude 4.7 and later models return a 400 error for `"enabled"`. Claude Opus 4.5 and Claude Haiku 4.5 have only extended thinking, so they keep `budget_tokens`.